Dmitri already has a GitHub token with write permissions lying around from a release script, and he is tempted to reuse it for a morning summary agent to save two minutes.

He should create a new one. The Daily brief quickstart in anthropics/claude-quickstarts, an agent that reads Slack channels and GitHub pull requests and posts a weekday brief, needs a GitHub fine-grained personal access token with read-only access to the repositories to be covered. Two permissions are required: Contents: read and Pull requests: read. The README's warning gives the reason: "Keep it read-only: the agent runs every GitHub tool without asking." No approval prompt stands between the agent and a GitHub call, so the token's permissions set the limit. Dmitri creates the token at `https://github.com/settings/personal-access-tokens/new` and puts it in `.env` next to the Slack token.